**I learn from numbers. Walk me through thinking once versus thinking between tool calls.**

Here is a made-up case of interleaved thinking, the between-calls reasoning supported on models such as Claude Opus 5.6. A user asks whether product MUG-7 sells out before a reorder lands. In both versions Claude thinks, then calls `get_record`: stock is 140, and weekly sales are 20, 35 and 61.

Thinking once, Claude looks up supplier SUP-2 right away, sees a lead time of 2 weeks, and answers that stock should last.

With interleaved thinking, Claude first observes that sales are climbing, so an average would be too low. It makes the same SUP-2 call, reasons that 2 weeks of this growth need more than 140 units, and answers that a sell-out in the second week is likely.